**Q: I assumed that subagents in a Claude Code dynamic workflow could see my conversation with Claude so far. Do they inherit the chat history?**

They don't. In the JavaScript script that drives a dynamic workflow, each `agent(prompt, options)` call spawns one subagent with a clean context. That subagent sees the prompt string it was handed and nothing else, so any detail it needs from your conversation or from an earlier stage has to go into that string. It is still a full Claude Code agent, working in your session's working directory with the tool allowlist you configured.

The `options` argument can set four things: a label, a phase, a JSON schema for structured output, and a model. A schema can force a verifier to return a structured verdict. Agents run on your session's model by default.